A bracketed label such as `[Destructive or Unwanted Actions]` attached to a blocked action in Claude Code identifies the policy or rule the action ran into. Claude is given this label, so it learns why the action was stopped. A name of this kind serves as the explanation in most sessions, though not all. It is the block reason returned by the classifier model in auto mode.